**Want a different auto-compact window for just one session. Don't want my saved settings touched.**

Pass `--autocompact` when you start Claude Code:

```bash
claude --autocompact 500k
```

The flag sets the auto-compact window for that session only and leaves your saved settings as they are. Its form is `--autocompact <auto|tokens>`, so the value is either `auto` or a token amount such as `500k`, and it accepts the same values as the `/autocompact` command. You need Claude Code v2.1.221 or later to use it.